# How to stop another team's CLAUDE.md from loading in your Claude Code sessions

The `claudeMdExcludes` setting in Claude Code lists CLAUDE.md files that should never load. These steps set it up for you alone.

1. **Create `.claude/settings.local.json`.** This file keeps the exclusions personal to you.

2. **Add the file to your gitignore.** Claude Code puts it in your global gitignore when it saves a setting there itself. A file you create by hand hasn't been through that step, so add the entry yourself.

3. **Write the pattern.** Patterns are globs compared with absolute file paths. Begin a relative-style pattern with `**/` so it matches anywhere in the tree.

```json
{
  "claudeMdExcludes": [
    "**/packages/web/**"
  ]
}
```

With this in place, every CLAUDE.md and every rules file under `packages/web/` is skipped. The root CLAUDE.md and the files in the packages you do work in load as usual.

4. **Adapt the pattern to other cases.**

| Goal | Pattern |
| :- | :- |
| Drop every package's CLAUDE.md and keep the root | `"**/packages/*/CLAUDE.md"` |
| Drop all packages whose names match, rules included | `"**/packages/legacy-*/**"` |
| Drop one file by absolute path | `"/home/user/monorepo/legacy/CLAUDE.md"` |

5. **Leave the list alone from task to task.** The exclusions are static and are not meant as a per-task switch. If you work on one package today and a different one tomorrow, launch Claude from the directory of the package in question and don't rewrite the setting.